Deciding whether and how to respond after a Claude Managed Agents agent goes quiet starts with the cause of the stop. In the sample event below, the nested type `requires_action` shows that the user has something to do, and `event_ids` lists `sevt_123`:

```json
{"id": "sevt_456", "processed_at": "2026-04-07T04:27:43.197Z", "stop_reason": {"event_ids": ["sevt_123"], "type": "requires_action"}, "type": "status_idle"}
```

The nested object is `stop_reason`, the part of a `session.status_idle` event that states the cause of the stop and the kind of action expected next.